The ellipsis rule shows how a stated reason improves a prompt for current Claude models, including Claude 4.6 and later models and Claude Haiku 4.5. The less effective version is a bare command:

```text
NEVER use ellipses
```

The more effective version explains the motivation:

```text
Your response will be read aloud by a text-to-speech engine, so never use ellipses since the text-to-speech engine will not know how to pronounce them.
```

Both prompts forbid the same punctuation. Only the second tells Claude where the output is going and why ellipses cause trouble there, giving it an explanation to generalize from.